`browser.toJSON()` is what goes into `tools` when a TypeScript program runs Claude's beta browser toolset in its own loop over `client.beta.messages.create`. Here `browser` is the driver instance, the object that operates the browser. The tool runner doesn't need the conversion and takes the instance itself:

```typescript
// manual loop: client.beta.messages.create
tools: [browser.toJSON()]

// tool runner: client.beta.messages.toolRunner
tools: [browser]
```

The Python SDK makes no such distinction, since `tools=[browser]` serves both `client.beta.messages.create` and `client.beta.messages.tool_runner`.